**Incident review: failed requests after a switch to Claude Sonnet 5.6 on Amazon Bedrock**

*Summary.* A ticket-triage service on Amazon Bedrock was switched to Claude Sonnet 5.6, and its requests began failing with a 400 status.

*Cause.* The service used automatic prompt caching, in which the request carries a top-level `cache_control` field in place of explicit cache breakpoints. Claude Sonnet 5.6 is served on Bedrock only through the `bedrock-runtime` endpoint (unless Anthropic's docs add Mantle), and that endpoint answers a top-level `cache_control` with a 400.

*Why it was missed.* The reviewer saw automatic prompt caching marked generally available on Bedrock and stopped there. Nobody read the exception for `bedrock-runtime` or compared the request code with that endpoint's documentation page, which lists what the endpoint lacks.

*Fix.* The top-level field was removed and explicit cache breakpoints were added, which is the way to cache prompts on `bedrock-runtime`.

*Follow-up actions.*

1. Flag every Bedrock change that targets Claude Fable 5.2, Claude Mythos 5.2, Claude Opus 5.6 or Claude Sonnet 5.6. All four run on `bedrock-runtime` alone. The Mantle exception applies to Opus 5.6 and Sonnet 5.6.
2. Review code for Opus 5.6 and Sonnet 5.6 against the endpoint's list of missing features, exactly as is done for Fable 5.2 and Mythos 5.2.
3. Confirm feature availability before code is written for Bedrock, Google Cloud Vertex AI, Microsoft Foundry or Claude Platform on AWS. Where the platform does not support a feature, use the first-party Claude API surface or take a different approach.